Someone who wants Claude's answers backed by real customer data, and who wants scattered feedback turned into decisions grounded in customer evidence, will find a Claude marketplace listing that claims to do both. According to that listing, the plugin works by connecting the user's customer intelligence to Claude. The plugin that makes these claims is named Dovetail.